Mei-Lin maintains a tool that already reads and edits her company's Zoom room connectors. A colleague now asks her to add a screen for viewing and changing a connector's secret key, and she wonders whether her existing permissions already reach it.

The granular scopes reference in the Zoom plugin, from Anthropic's knowledge-work-plugins repository, gives an API Connector's private key its own granular OAuth scopes, the permission strings tied to endpoints. They sit in the Conference Room Connector (CRC) tables, apart from the connector's `apiconnector` scopes:

```
crc:read:apiconnector_private_key:admin
crc:read:apiconnector_private_key:master
crc:update:apiconnector_private_key:admin
crc:update:apiconnector_private_key:master
```

"Get an API Connector's private key" is listed with the `read` scope, and "Update an API Connector's private key" with the `update` scope, each ending in `:admin` or `:master`. Mei-Lin's new screen therefore calls for these scopes in addition to `crc:read:apiconnector` and `crc:update:apiconnector`.